Unplanned model changes are what the operator of a greenhouse-monitoring agent wants to be paged about. The agent normally runs on `claude-fable-5-1`, its router sometimes picks `claude-opus-5`, and he has set the Claude API's `prefix_mismatch_behavior` to `"error"`, hoping each swap will fail visibly. The pager stays silent.

That mode watches something else. As of 2026-09-03, `"error"` makes edits to earlier conversation content loud; a change of model does not fail the request. Replayed `thinking` blocks, the reasoning from previous turns, go through a separate model check that has no error setting, so a block the current model cannot read is simply dropped.

For the downgrade to Claude Opus 5, the visible signal comes with the beta header on: each dropped Claude Fable 5.1 block is reported with type `thinking_dropped` and reason `model_binding_mismatch`. He can also have the router log every change to the `model` field.